**Porting checklist: moving search results out of a tool call in the Claude Messages API**

Suppose a recipe assistant always runs the same search before answering. The application can run that search itself and hand the hits to `claude-opus-5-6` in the first request. Work through these checks.

1. **Confirm the product.** The Messages API allows `search_result` blocks either in a tool result or at the top level of a user message. Managed Agents accepts them only in tool results, so this port does not apply there.

2. **Rebuild the user message.** In the Python SDK, the `content` list takes the search results followed by the question:

```python
from anthropic import Anthropic
from anthropic.types import SearchResultBlockParam, TextBlockParam

client = Anthropic()

response = client.messages.create(
    model="claude-opus-5-6",
    max_tokens=1024,
    messages=[{"role": "user", "content": [
        SearchResultBlockParam(
            type="search_result",
            source="https://example.com/recipes/focaccia",
            title="Focaccia",
            content=[TextBlockParam(type="text", text="Let the dough rise for two hours.")],
            citations={"enabled": True},
        ),
        TextBlockParam(type="text", text="How long should the dough rise?"),
    ]}],
)
```

3. **Leave the prompt alone.** With citations enabled, `claude-opus-5-6` adds them automatically whenever it draws on a search result, whichever way the result arrived. Citations default to off, and every search result in the request must use the same setting. A request for JSON-only output might produce few or no citations.

4. **Keep the response parser.** The cited answer has the same shape on both routes. The assistant's `content` is divided into several `text` blocks. Those built on a search result have a `citations` array, and the connecting text between them can lack the field entirely.